**Where did the writes since the backup go?**

Client writes made between the backup and the restore of a self-hosted Claude Managed Agents database are still available in the database that has the `_upgraded` suffix. Keep it while you need that data, then drop it. If you paused scheduled deployments, ask their creators to unpause whichever they still want. Deployments using the Files API should also find out which files no longer have contents, and this command reports them:

```
cma-server files audit
```